The clock requirement for Keycloak with a self-hosted Claude Managed Agents deployment is that the clocks on Keycloak and on the deployment's servers differ by less than 30 seconds. It matters when testing a realm that accepts the deployment's workload authorization grants. If a tool call that must work, such as the repeat call after a test change is undone, gets an `answer` of `invalid_client` or `invalid_grant`, the clocks can be the cause.